**Did building his own memory system actually help the Twilio PM judge Anthropic's Managed Agents, or was it wasted effort once the announcement came out?**

Michael Carpenter said it made him a good evaluator. Having built local memory and dreaming himself for the Feature Factory, his Claude Code project at Twilio, he said he knows exactly what dreaming costs his team, what memory search latency looks like, and which curation rules really matter. That lets him assess Managed Agents from first principles instead of from docs or theory, so any move to managed infrastructure would be for the right reasons. Because his team had mapped the problem space themselves, he described Anthropic's announcement as "validation, not revelation."